An internal staff-directory tool at a retail chain can read recent events but gets an error whenever it asks for the list of people or groups. One credential yields a 403 and another yields a 400, so the developer suspects two separate bugs.

Both errors are expected here. The chain's Claude Console organization is linked under a Claude Enterprise parent and has Enterprise Frontier Safeguards, while the parent's Compliance API remains off. Under those conditions, Compliance API endpoints such as those for users, groups, roles, chats, files, and projects all fail.

The status code depends on the key. A Console Admin API key (`sk-ant-admin01-`) receives a 403, because that key type cannot carry the scopes these endpoints require. A key that does hold the right scopes receives a 400 error, "Compliance API not enabled". Swapping keys therefore changes the error without unlocking the data while the parent's API is off.